**`bearer` or `basic`? I have a token for one vendor and a username/password for another, both going into a Claude Tag Bundle.**

Use `bearer` for the token, since that type covers an API key or token sent in an HTTP header. Use `basic` for the username and password.

For `bearer`, the `auth` object carries a `headers` list of `name` and `value` pairs. Each `value` is the header's entire value, so write the scheme yourself when the vendor expects one. In Python:

```python
import os

secret = os.environ["BILLING_API_KEY"]
auth = {
    "type": "bearer",
    "headers": [{"name": "Authorization", "value": f"Bearer {secret}"}],
}
```

Here the value is `Bearer <secret>`, not the secret alone. These types belong to the Claude Tag API, a beta that only Claude Enterprise organizations can use.